Thinking parameters, meaning the thinking mode plus `budget_tokens` in extended mode, are rendered into the prompt that the Claude API builds. For prompt caching, which matches stored prefixes across the `tools`, `system` and `messages` levels, this has one certain and one conditional consequence. Changing the configuration always invalidates message blocks, whatever the model. The tools and system caches are invalidated as well only on models that render the thinking configuration ahead of them.